Suppose one Claude Managed Agents session needs an extra tool, or a developer wants to test another model once. Updating the stored agent would create a new version, which is more than a one-off experiment calls for. Session creation can instead swap out the `model`, `system`, `tools`, `mcp_servers` or `skills` for just that session. The request identifies the base agent by `id`, adding `version` if something other than the latest is wanted, and sets the `agent` object's type to `agent_with_overrides`.